An operations lead at a wealth management firm is reviewing what new hires will see on their first day. She wants to know when the sample question to the alternative investments assistant appears, and whether it will pop up whenever someone pulls data.

Anthropic's Claude for Financial Advisors plugin, a set of workflows for Claude Cowork, settles this in `providers/cais/new-advisor-example.md`. That file sets the rules for showing a new advisor an example of what CAISey, CAIS's assistant, can answer. The rules are for onboarding, and they apply once CAIS is connected. A read of CAIS never shows this example. So the demonstration belongs to the first-run setup, and advisors who later draw on CAIS for ordinary work won't be shown it as part of those reads.